**Storage destinations: the row menu's Delete option**

**Storage destinations** is the part of the Claude Console where you remove a storage destination, Anthropic's record of a bucket you connected for Enterprise Frontier Safeguards customer-owned storage (beta). For a Google Cloud Storage destination that shows **Needs setup** or **Ready**, open its row menu and select **Delete**. The bucket itself stays in your Google Cloud project, along with the grants that Anthropic was given.